A logistics team is building a tool that summarizes drivers' delivery notes. Its developer found Claude in Model Garden, Google Cloud's listing of models, and began assembling prediction URLs by hand in a script. He also wonders whether he needs an Anthropic organization before anything will work.

He is looking at Claude Models on Google Cloud (Google managed), where Google operates Claude as part of Google Cloud's Agent Platform. No Anthropic organization is involved. The starting path is to install an SDK first and make the first request afterward.

The SDK is the Anthropic SDK for his language, and the client for this offering has `Vertex` in its name: `AnthropicVertex`, or `AnthropicVertexClient` in C#, `VertexBackend` in Java and `vertex.WithGoogleAuth()` in Go. His project needs the Agent Platform API, `aiplatform.googleapis.com`, enabled. Requests authenticate with Google Cloud credentials, including Application Default Credentials.